Ingrid leads engineering at a museum ticketing company and is writing next quarter's plan for the AI agents her group runs on Claude. She wants a short checklist of techniques for getting more value from the text the agents process, which is counted in units called tokens.

Anthropic offers such a list in the Code with Claude session "Getting more out of the Claude Platform." It covers five items: prompt caching; tool search, programmatic tool calling and compaction, which it presents as ways to keep context lean for long-running agents; and the advisor strategy, which it presents as a cost-effective intelligence boost. The session's description treats them as a group: "Together, they're a set of patterns you can apply to your agents today to get more from every token."

Ingrid can put those five names in her plan and have her developers watch the recording on claude.com.